**Q: Before I tear down our CI identity setup: what does `terraform destroy` take along with it?**

With the Anthropic Terraform provider, most of these resources are archived permanently, and some take their keys with them:

| Resource | Effect of destroy |
| --- | --- |
| `anthropic_workspace` | Archived permanently, with its Developer API keys |
| `anthropic_service_account` | Archived permanently, with its service account keys |
| `anthropic_federation_issuer` | Archived permanently |
| `anthropic_federation_rule` | Archived permanently |
| `anthropic_telemetry_destination` | Deleted |

Check what still uses those keys first, since the archive can't be undone. These effects apply only when deletion protection isn't in the way. Some resources have it on by default, and while it's on, destroy stops with an error.